`authorizationServer`, in a managed MCP server entry's `oauth` object, points Claude Desktop on 3P at the sign-in host for a GCC High or DoD tenant. These tenants can't use brokered sign-in for managed MCP servers, so the sign-in goes through the system browser. Set the field alongside `clientId` and `scope`, leave `tenantId` and `authFlow` unset, and register the loopback redirect URI. In this `oauth` object, the uppercase values are placeholders:

```json
{
  "authorizationServer": ["https://login.microsoftonline.us/TENANT_ID/v2.0"],
  "clientId": "CLIENT_ID",
  "scope": "SCOPE"
}
```